**Q: I'm writing a TypeScript agent and would love a smallest-possible example of hooking it up to a remote MCP server. Is there a public one I can try it against?**

Try the Claude Code documentation server, which speaks the Model Context Protocol (MCP) over HTTP. With the TypeScript Claude Agent SDK:

```typescript
import { query } from "@anthropic-ai/claude-agent-sdk";

for await (const message of query({
  prompt: "Use the docs MCP server to explain what hooks are in Claude Code",
  options: {
    mcpServers: {
      "claude-code-docs": {
        type: "http",
        url: "https://code.claude.com/docs/mcp"
      }
    },
    allowedTools: ["mcp__claude-code-docs__*"]
  }
})) {
  if (message.type === "result" && message.subtype === "success") {
    console.log(message.result);
  }
}
```

The `mcpServers` entry declares the server with `type: "http"` and its `url`. The wildcard in `allowedTools` permits all of that server's tools. The loop prints `message.result` once a `result` message with subtype `success` arrives.